Seconds after launching an agent to draft allergen labels, a bakery manager realizes she picked last year's menu. The developer's stopgap has been to send a chat message reading "please stop."

Claude Managed Agents has a dedicated event type for this: `user.interrupt`, which interrupts a running session (one run of an agent). It is posted to the session's events endpoint, the same URL that accepts user messages. The event consists of its `type` alone, with no `content` and no other field. Over raw HTTP with cURL:

```bash
HEADERS=(
  -H "Content-Type: application/json"
  -H "x-api-key: $ANTHROPIC_API_KEY"
  -H "anthropic-version: 2026-10-21"
  -H "anthropic-beta: managed-agents-2026-04-01"
)

curl -X POST https://api.anthropic.com/v1/sessions/$SESSION_ID/events \
  "${HEADERS[@]}" \
  -d '{"events": [{"type": "user.interrupt"}]}'
```

The body still wraps the single event in the `events` array, and the common headers include the `managed-agents-2026-04-01` beta header. `$SESSION_ID` is the ID of the label-drafting session.